**Honeycomb and New Relic: on Anthropic's partner list for Claude tracing, yes or no?**

Yes to both. Honeycomb appears as an observability platform for the new shape of software, and New Relic as an intelligent observability platform. Each can receive Claude OpenTelemetry traces, which record Messages API requests, tool uses and Managed Agents sessions.

They are two of 19 named partners, and being listed isn't a requirement: the condition for a destination is that it accepts the OpenTelemetry Protocol (OTLP). When you add a destination for API tracing in the Claude Console and select a partner platform as the **Provider**, the Console sets a span content limit that the platform accepts.